The general manager of a field services business has no software engineers on staff. A board member has suggested commissioning a bespoke system to handle dispatch, and she wonders whether that is wiser than buying something that already exists.

Anthropic's ai-readiness skill, part of the private-equity plugin in its financial-services repository, answers with the principle "Off-the-shelf first." It tells Claude to favor tools that a portfolio company can buy and deploy. The reason it gives is that custom builds are slow, expensive and fragile for companies without engineering depth, which describes this business.

The preference shows up in the skill's per-company scan. For each opportunity, Claude notes whether it is buy-off-the-shelf or needs a light build, and the gate question about piloting in 30 days assumes one team, one workflow and off-the-shelf tooling.